A copywriter reading through a sample ad policy wondered whether a headline calling a mattress "the best" would get the ad thrown out.

Under the sample ad creative policy in Anthropic's claude-cookbooks content moderation example, written for the made-up Northwind Media Network, that word leads to a flag. Clause 2.1 says superlatives and absolutes ("#1", "best", "guaranteed", "instant", "miracle", "risk-free") need substantiation that can't be verified at review time, so any creative using them is flagged for manual review rather than rejected.

The policy separates outright rejection from flagging in other clauses too. Comparative advertising that names or shows a competitor brand is flagged for legal review under clause 2.2. Clause 3.1 rejects creatives where text covers a high proportion of the image, while medium coverage is flagged with a recommendation to reduce. For gambling ads, clause 1.2 prohibits claims of guaranteed winnings or "risk-free" bets outright.